# Review of a team cheat sheet for Claude Code sessions

A developer proposed this snippet for a team whose members run several Claude Code tasks at once in git worktrees of one repository:

```bash
# 1. Start a session without a name
claude
# 2. Later, cd back into the SAME worktree, then:
claude --resume auth-refactor
# 3. Inside a session, "/resume <name>" behaves identically
# 4. Use step 2 for desktop-app sessions too
```

**Step 1.** Step 2 resumes `auth-refactor`, but nothing here assigns that name. Start with `claude -n auth-refactor`. Someone who forgets can run `/rename auth-refactor` during the session, which also puts the name on the prompt bar, or can highlight the session in the session picker and press `Ctrl+R`. Descriptive names make sessions findable in the picker and resumable by name, and parallel work like ours is where that matters most.

**Step 2.** Returning to the same worktree is unnecessary. Names resolve across the current repository and all its worktrees, and an exact match resumes directly even when the session lives in another worktree.

**Step 3.** "Identically" holds only for exact matches. Given an ambiguous name, `claude --resume <name>` opens the picker with the name filled in as a search term, whereas `/resume <name>` reports an error. In that case the user should run `/resume` on its own to get the picker.

**Step 4.** Remove this line. Resuming by name applies to sessions named through a CLI route or from claude.ai, while a desktop-app session resumes in the desktop app.

Revised version:

```bash
claude -n auth-refactor          # start with a name
claude --resume auth-refactor    # resume from any worktree of the repository
```